**Q: `init completed successfully` showed up in the Docker Compose log, so I'm about to close the ticket on our Claude Enterprise MCP tunnel. Objections?**

One objection: that line shows that setup passed, and a follow-up remains. It depends on what was happening beforehand.

If setup interrupted an install or another procedure, go back and finish it. During a rebuild of `data/` without a backup, for example, that means creating both containers again, unless switching certificate authorities already did so, and having an Owner revoke the old connect token if the token is new.

If setup interrupted nothing, check whether the tunnel should switch to a certificate authority (CA) that setup added. The same follow-up applies on Helm and Argo CD. Research preview tunnels need release 3.0.0 or later.